**After my agent refused a request, its scripts seemed to stop getting anything done, and I see no tool events at all. If I send another message, do I lose those scripts? This is Claude Managed Agents with async tools.**

You keep them. When the primary thread stops on a refusal, your next message leaves the open scripts in place, and the agent can read that message before the scripts end.

The silence has a separate cause. Following a refusal, new calls from scripts fail, and these failed calls have no event. They go on failing until the agent gives a response that isn't a refusal. This behavior applies to the Managed Agents beta, header `managed-agents-2026-04-01`.